**Three conditions for trustworthy professional AI**

Grounding in authoritative content, validation for accuracy and security built in at the core are the three qualities that one Anthropic partner says AI needs before professionals can trust its results. The partner called this "the next frontier of trusted AI" and claimed to be leading there by way of its work with Anthropic. That view comes from Thomson Reuters.